Only one OAuth scope is given for retrieving a Zoom webinar's archive token for local archiving, according to the Zoom plugin's granular scopes reference in the anthropics/knowledge-work-plugins GitHub repository. No base form without a suffix is listed, and no `:master` form is listed either. The endpoint, named "Get a webinar's archive token for local archiving", appears with just the admin scope `webinar:read:local_archiving_token:admin`.